**One set of site permissions for the built-in browser and Claude in Chrome**

In an organization that runs Claude Desktop on third-party (3P) from the Enterprise Admin Console, the built-in browser and the Claude in Chrome extension share their site permissions. An edit reaches users with no restart needed. The administrator picks between two approaches, blocking specific sites or allowing only specific sites, and enters those sites in one dialog. To reach it, open **Organization settings** on claude.ai, go to **Capabilities** under **Desktop 3P**, find **Browser site permissions**, and click **Manage site permissions**.